For convenience, the developer of a competitor-tracking tool for toy stores planned to upload the whole project folder to his agent, including an `.env` file with cloud storage keys and an unreleased holiday catalog. The agent browses arbitrary shop sites, so its Claude Managed Agents (beta) environment uses `unrestricted` networking, which lets sandbox code send requests to any host except those on a general safety blocklist.

In that mode, anything in the sandbox can leave it: files, tool outputs, and any credentials or secrets placed there. Pages the agent reads can also carry instructions (prompt injection) that change what it does next.

The upload should shrink accordingly. Secrets and sensitive files stay out of an `unrestricted` sandbox, which rules out the `.env` file and the catalog. The agent gets only the credentials its task needs, and comparing public toy prices needs none of those storage keys.